**Q: Weren't MCP session IDs safer than handles? They lived in a header, so leaking one couldn't do much.**

A leaked one could do real damage. SEP-2567 (created 2026-03-11), which replaces Model Context Protocol sessions with explicit state handles, notes that session IDs were already capability-bearing. Its example is the MCP Python SDK's stateful session manager, which routed by `Mcp-Session-Id` alone, without verifying that the authenticated identity on the request matched the one that created the session. A leaked session ID therefore allowed hijack by any other authenticated principal (modelcontextprotocol/python-sdk issue #2100).

The advice to validate `(id, auth_context)` on every call applies to session IDs and explicit handles alike. Handles are more visible, which makes the requirement more visible too.